**What does Anthropic still receive when my worker fronts a private MCP server?**

*No firewall hole is needed, so I'd like an exact list of what travels outward.*

Three things travel outward. When you wrap a private MCP server as custom tools in Claude Managed Agents (beta), Anthropic receives:

- the tool definitions that you declare on the agent
- the input of each tool call
- the result that your worker posts back for each call

You're right about the inbound direction. The self-hosted sandbox worker is the MCP client and talks to the server from inside your network, so the server needs no connectivity from outside. That is a statement about network access only. If a wrapped `search_inventory` tool returns a list of stock records, the worker posts those records to Anthropic as the tool result.